Microsoft 365 shows up twice among the other options in the connector table of Anthropic's product-management plugin: once for calendar and once for email. The MCP servers the plugin includes for those two categories are Google Calendar and Gmail respectively. Files in this plugin, found in the knowledge-work-plugins repository, refer to the connected tools through the placeholders `~~calendar` and `~~email`.